**`failure_reasons` on `account_migration_failed`**

`failure_reasons` is an optional array on the `account_migration_failed` activity in the Claude Compliance API, explaining why a personal Claude account's migration into an organization did not complete. Each reason is listed once. Within the values, "source" refers to the member's personal account and "target" refers to the organization. New values may be added over time, so a client should treat any value it does not recognize as a generic failure. Although `"unspecified"` is among the listed values, it is never emitted.